During an evening release, Tomasz, an operations engineer at a ticketing firm, needs to reword an agent's system prompt from a bare shell. He has curl, AWS credentials in environment variables and no SDK installed.

That is enough for the beta Update Agent endpoint of Claude Managed Agents on Amazon Bedrock. The request is signed with AWS SigV4 through curl's `--aws-sigv4` option and carries the `anthropic-version` and `anthropic-beta` headers:

```bash
curl https://bedrock.$AWS_REGION.amazonaws.com/anthropic/v1/agents/$AGENT_ID \
    -H 'Content-Type: application/json' \
    -H 'anthropic-version: 2026-10-21' \
    -H 'anthropic-beta: managed-agents-2026-04-01' \
    --aws-sigv4 "aws:amz:$AWS_REGION:bedrock" \
    --user "$AWS_ACCESS_KEY_ID:$AWS_SECRET_ACCESS_KEY" \
    -H "x-amz-security-token: $AWS_SESSION_TOKEN" \
    -d '{
          "system": "You answer questions about event tickets.",
          "version": 1
        }'
```

The access key ID and secret key go in `--user`, and the session token travels in the `x-amz-security-token` header. The `version` value is the agent's current version, and the request fails if it does not match the server's.